**Q: I've done plenty of C++ event handling. With the Zoom Video SDK for Windows, I can override only the few callbacks I care about and skip the rest, yes?**

No. The SDK delivers events through the observer pattern: your app subclasses `IZoomVideoSDKDelegate`, and the SDK calls its methods when something happens. According to the Zoom plugin's "SDK Architecture Pattern" guide in anthropics/knowledge-work-plugins, all 80+ callback methods must be implemented, even if they are empty. Put real logic in the ones you need and give the others empty bodies:

```cpp
class MyDelegate : public IZoomVideoSDKDelegate {
public:
    void onSessionJoin() override {
        std::cout << "Joined session!" << std::endl;
    }
    void onError(ZoomVideoSDKErrors errorCode, int detailErrorCode) override {}
    void onUserLeave(IZoomVideoSDKUserHelper*, IVideoSDKVector<IZoomVideoSDKUser*>*) override {}
    // ... every remaining callback
};
```